A logistics company uses Claude for dispatch planning, and its platform team would like a decade of history on every investigation Anthropic has asked it to carry out. The default retention falls short of that.

With Enterprise Frontier Safeguards (beta), those records live in the Case bucket. They are Safety Cases (requests to investigate messages), Safety Notices (messages from Anthropic) and your response files. On Amazon S3, all three expire after 2,555 days by default. To keep them longer, set a parameter when you deploy the bucket's setup file:

- CloudFormation: `ReviewExpiryDays`
- Terraform: `review_expiry_days`

The same number governs older versions. After one of these files expires, is replaced or is deleted, it stays as a noncurrent version for up to that number of days. Transcripts have their own limit of up to 30 days, so copy those elsewhere if they are needed longer.